`ClientExceptionInterface` (from PSR-18) and `Anthropic\Core\Exceptions\RetryableException` are the two exceptions that the Anthropic PHP SDK treats specially when a middleware throws them. The first is handled as a connection error and surfaces as `APIConnectionException`. The second makes the SDK retry the attempt, and it is thrown unchanged once no retries are left. Any other exception from a middleware reaches your code unchanged.